Where a company has employees, when legal reviews hires and terminations, which flags mark a termination as high-risk, and what escalates in each jurisdiction are the four key things that claude-for-legal's employment-legal plugin stores after setup. They are laid out according to the template `${CLAUDE_PLUGIN_ROOT}/CLAUDE.md` and written to the plugin config at `~/.claude/plugins/config/claude-for-legal/employment-legal/CLAUDE.md`. The resulting file is called the practice profile, and the `cold-start-interview` skill is what produces it.